# Questions and answers: HubSpot lists, bulk links and engagement IDs

These answers follow the API reference of the hubspot plugin in anthropics/claude-tag-plugins.

**How are the members of a HubSpot list retrieved?** Lists (v3) group contacts, companies and other records for marketing segmentation. A list is found by name with `POST /crm/v3/lists/search` and the body `{query, offset, count}`. Its record IDs then come from `GET /crm/v3/lists/{listId}/memberships`.

**Can any list be edited by record ID?** No. `PUT /crm/v3/lists/{listId}/memberships/add` and `PUT /crm/v3/lists/{listId}/memberships/remove` accept `[recordId, ...]` for MANUAL and SNAPSHOT lists only, and DYNAMIC lists are excluded.

**How can associations, the links between records, be handled in bulk?** Three `POST` endpoints sit under `/crm/v4/associations/{from}/{to}/batch/`. `batch/read` accepts `{inputs:[{id}]}` up to a maximum of 1000. `batch/create` accepts `{inputs:[{from:{id}, to:{id}, types:[...]}]}` up to a maximum of 2000. `batch/archive` accepts `{inputs:[{from:{id}, to:[{id}]}]}`.

**Which built-in type ID links an engagement to a contact?** It depends on the engagement. A task uses 204, a note 202, a meeting 200, an email 198 and a call 194, each in the direction from the engagement to the contact.

**What about quotes and line items on a deal?** From a deal, a line item is linked with 19 and a quote with 63. Toward a deal, a line item uses 20 and a quote uses 64.

**Are these numbers safe to use from memory?** When in doubt, the plugin says to discover them live from `GET /crm/v4/associations/{from}/{to}/labels`, because a stale or misremembered ID silently links the wrong records.